**Q: I thought Claude Code only started in auto mode if you were on Pro, Max, Ultra, or Team. Is that still how it works?**

That plan restriction describes versions of Claude Code before v2.1.283. On those earlier versions, auto mode is the built-in starting permission mode only on Pro, Max, Ultra, and Team plans.

With v2.1.283 or later, auto mode is the built-in starting permission mode for interactive terminal and VS Code sessions. Auto mode is the mode in which a classifier model reviews Claude's actions instead of you. It requires a supported model, and your organization can turn it off.

Some surfaces and settings change which mode a session starts in, and you can switch a running session to another permission mode whenever you like.